**Where structures, platform definitions and raw data types live in the Zoom Video SDK for Linux**

To get the raw data types of the Zoom Video SDK for Linux, a C++ file includes `zoom_sdk_raw_data_def.h`. Platform definitions sit in a separate file, `zoom_video_sdk_platform.h`. Code that needs the SDK's structures and enums finds them in `zoom_video_sdk_def.h`. This mapping from content to file name follows the Zoom plugin's Linux API reference, part of Anthropic's knowledge-work-plugins repository on GitHub.

```cpp
#include "zoom_sdk_raw_data_def.h"
#include "zoom_video_sdk_platform.h"
#include "zoom_video_sdk_def.h"
```